Callum, a marketing analyst, wrote detailed instructions for his AI agent on summarizing campaign results and saved them as an Agent Skill, a folder with a `SKILL.md` file. He labeled it vaguely as "helps with stuff" and put the real explanation deep in the instructions, assuming the agent reads everything when it starts.

That assumption is wrong. Agent Skills load through progressive disclosure, and its first stage, discovery, happens at startup. In discovery the agent loads only the name and description of each available skill, just enough to know when that skill might be relevant. The instructions are not loaded at this point.

So Callum rewrites the metadata in `SKILL.md`. He sets `name` to `campaign-summary` and makes the `description` state that the skill summarizes marketing campaign results, since those two fields are all the agent sees of it at startup.